The `anthropic-workspace-id` response header lets you test workspace routing on the Claude API. After you set up one workspace for customers who are eligible for zero data retention (ZDR) and another with 30-day retention for those who aren't, send one request through each. Check that the header matches that workspace's ID. Until ZDR access is on, run the test with a model that doesn't require data retention.